For an app that reads a Zoom account's configuration, the APIs of interest include "Get account settings", "Get locked settings", "Get an account's webinar registration settings" and "Get indicators settings", the last of which also appears in a deprecated version. Add "Get account's managed domains" and "Get account's trusted domains", and the result is the full API list that the Zoom plugin's classic scopes reference (anthropics/knowledge-work-plugins) gives for `account:read:admin`, the scope labeled "View account info".